Fetching a Zoom cloud recording or transcript file takes credentials as well as a link. In the Recording & Transcription guide of the Zoom plugin for Claude, the video example carries the comment "Download URL requires authentication" and attaches a Bearer token to the request:

```javascript
const downloadUrl = file.download_url;

const response = await axios({
  method: 'GET',
  url: downloadUrl,
  headers: {
    'Authorization': `Bearer ${accessToken}`
  },
  responseType: 'stream'
});
```

The same header accompanies the guide's transcript download, since that also requests the file's `download_url`.